An in-house counsel at an acquiring company has linked the seller's document room to Claude and is staring at the chat bar. "Review these files" feels too loose, and he isn't sure what to ask for.

Claude Cowork has a recommended prompt for data room diligence, which works with or without the Corporate Legal plugin:

```
Read every document in the connected data room. Categorize each by type, then for the material contracts extract counterparty, term, change-of-control, assignment, and consent provisions. Flag the material issues and draft the diligence summary with a citation back to the source document and section for every entry.
```

It asks for five things in order: read everything, sort by type, extract five named items from the material contracts, flag the material issues, and draft the cited summary. He pastes it in with his working folder, containing the request list and summary template, selected.